Omar's invoice-formatting skill for Claude Code kept triggering on unrelated questions, so he wrote a test asserting that it stays quiet. The check shows up in the report as `scored: false`.

In a two-arm run of `claude plugin eval` (Claude Code v2.1.269 or later), a case runs with the plugin (the with-arm) and without it (the without-arm), and `tool_used` graders on the `Skill` tool are excluded from the score by default. Setting `arm: both` on a grader scores it in both arms, which suits a "must not invoke the skill" check with `min: 0` and `max: 0`:

```markdown
---
type: tool_used
tool: Skill
input_match: '"skill"\s*:\s*"(?:[\w-]+:)?invoice-format"'
min: 0
max: 0
arm: both
---
```

Here `invoice-format` is the skill's directory name under `skills/`.